When several jurisdictions apply to one AI use case and their regimes point to different outcomes, a choice has to be made about which treatment governs. The answer given to Claude is the strictest one that applies, and convenience is explicitly rejected as the basis for choosing. That position is held by use-case-triage, the skill that classifies proposed AI use cases as approved, conditional or not approved in the ai-governance-legal plugin of Anthropic's claude-for-legal repository.